**Why a wrong MCP tunnel domain or ID needs its own procedure**

An MCP tunnel install in Claude Enterprise includes a setup component. The first time that component runs, it saves two values: the tunnel domain and the tunnel ID. It has no way to check the domain. A mistake made at installation is therefore stored as entered, and correcting it means following a fixed sequence of steps in order.

The correct values come from claude.ai. Someone with the Owner or Primary Owner role goes to **Organization settings > Tunnels** (https://claude.ai/admin-settings/tunnels), opens the page of the tunnel that the install should use, and reads the domain and ID there.

Where the values are edited depends on how the tunnel was deployed:

| Deployment | Domain | ID | Location |
|---|---|---|---|
| Helm | `tunnel.domain` | `tunnel.id` | your values |
| Docker Compose | `TUNNEL_DOMAIN` | `TUNNEL_ID` | the first host's `.env` |

Each wrong value gets edited, but the edit is held back for now. The procedure next settles whether the install needs credentials for the correct tunnel, and deployment comes after that.

One group of tunnels has a version condition. A research preview tunnel in claude.ai is recognizable from its page, which carries a **Beta** badge, shows **Beta token**, or lacks a **Connect tokens** section. For such a tunnel, the correction steps hold only on release 3.0.0 or later. An install on an older release should follow the upgrade from research preview, or its operators should contact their Anthropic account team.